After months of trying add-ons, a freelance web developer has lost track of which ones he installed and which are switched on. He also keeps pasting answers into his notes and losing the headings and lists along the way.

Version 2.1.163 of Claude Code addressed both problems. It added the `/plugin list` command, which lists installed plugins and accepts two filters:

```
/plugin list
/plugin list --enabled
/plugin list --disabled
```

The `--enabled` filter narrows the list to enabled plugins, and `--disabled` narrows it to disabled ones.

The same release gave the `/btw` command a "c to copy" shortcut. Pressing `c` copies the raw markdown answer to the clipboard, and because the markdown itself is copied, the formatting is preserved when he pastes it elsewhere.